**Am I right that Goony can adjust the schedule midweek if I fall behind, and that it isn't just a plan made once on Sunday?**

Yes. The Claude marketplace listing for Goony, a weekly planner plugin, says that it re-plans the rest of the week when you report a change in chat. The listing gives two examples of such reports: "I skipped the gym" and "the pset took an extra hour." After a message like either of those, Goony reworks what remains of the week. The listing also describes a way to check in at any moment: ask "what should I do now?" and Goony answers from your real calendar.